**I assumed I'd have to hand-write the `DCAppAttestService` calls so my Mac app can reach the Claude API without a key. Where do I start?**

You don't write attestation code. For an iOS or macOS app, the Swift-side configuration of App Attest happens in the Claude for Foundation Models Swift package. Create an app integration in the Claude Console, copy its client ID (`clid_...`), and pass it to `.appAttest(clientID:)`. Your Xcode target also needs the **App Attest** capability.

The package requests a challenge from Anthropic, attests the device, exchanges the attestation for an access token, and requests new tokens as they expire. It is in beta, requires the OS 27 betas, and its APIs might change. App Attest needs a physical device with a Secure Enclave and works only for requests to `api.anthropic.com`. In the Simulator, use an API key.